# The token cache that ties a profile to `~/.aws`

The token from `aws sso login` always lands in `~/.aws/sso/cache`, no matter where the profile is stored. That matters for Claude Desktop SSH remote sessions on Amazon Bedrock when `inferenceBedrockAwsDir` points to a different folder. On a host whose only path to AWS is a proxy, the Claude Code engine fails to sign in with such a relocated profile. The kind of profile to leave in `~/.aws`, on device and host alike, is the single sign-on profile.